**What does "entity-level control" mean in the finance plugin's audit skill?**

In the audit-support skill of Anthropic's finance plugin, found in the knowledge-work-plugins repository on GitHub, entity-level controls are broad controls that operate at the organizational level and affect multiple processes. They apply across the company as a whole instead of within a single workflow such as paying invoices or approving journal entries. The skill treats them as one of its common control types for SOX 404 work, next to IT general controls, manual controls, automated controls and IT-dependent manual controls. SOX Section 404 requires management to assess how effective its internal controls over financial reporting are. The skill assists with that workflow but does not provide audit or legal advice.